"Stop everything before you swap" is the rule for the database swap in a Kubernetes restore of self-hosted Claude Managed Agents. Ignoring it can cost sessions created since the backup their files before you've copied them. The order is:

1. In every environment, stop the dispatcher, which manages sandboxes, and end the sandbox pods.
2. Stop the servers.
3. Rename the databases, so that `<database>` becomes `<database>_upgraded` and `<database>_restored` becomes `<database>`.